Three bug tickets are open against a music school's lesson-booking agent, written in Python on the Claude API with adaptive thinking. The first says the code misreads responses that start in an unexpected way. The second reports a 400 error after a helper rebuilt the thinking blocks from their text. The third concerns a cleanup job that rewrites old messages.

Each ticket matches one of the three habits that every Claude agent with thinking needs. Read content blocks by their `type` (`thinking`, `tool_use`, `text`), since a thinking block may be absent. Send each response back whole, because edited or rebuilt thinking blocks produce a 400 error. Only add to the `messages` history, because preserved thinking ties each thinking block to what came before it.

```python
for block in response.content:
    if block.type == "text":
        print(block.text)
messages.append({"role": "assistant", "content": response.content})
```